**The rules helper forgot the rulebook**

A board game café offers a rules helper built on Claude Managed Agents. At the start of a session, Nikolai's code sends a link to the rulebook PDF. Partway through one evening, the agent keeps replying but no longer works from the rulebook, even though it was sent hours earlier.

An organization admin had turned off **Allow images and PDFs by URL** in the Claude Console. In a Managed Agents session, that makes the agent continue without any image or PDF that has a `url` source, including files sent before the change.

Switching the setting back on does not return the dropped PDF. Nikolai has to send the rulebook again in a new message. A change to the setting can take up to an hour to apply, while base64-encoded and `file_id` sources work whether it is on or off.